**Does building an ask-anything assistant for a single trade, say veterinarians, move it out of the promptable category?**

No. On Claude Platform, a general-purpose assistant is a promptable offering, and that includes an assistant built for one profession. Two things describe the typical product: end customers can ask anything, and they get Claude's answers as written. A veterinarian who can type any question and read Claude's reply in the form Claude wrote it has both. The intended audience is narrow, but the classification depends on what the people using the product can do, so an assistant of this kind stays promptable.